Gareth wants to share his MCP debugging session on the office network. His plan is to set a long, strong token of his own so nobody can guess it.

That won't protect the MCP Inspector (v2). The backend injects its API token into the HTML served at `GET /`, so that reloading the page or opening a bookmark keeps working. Anyone who can load the page can read the token straight out of it. A custom value pinned with `MCP_INSPECTOR_API_TOKEN` is disclosed exactly like a generated one. What matters more than the token's value is the bind address, meaning who can reach the page in the first place. Gareth should keep the default `127.0.0.1` bind, or put an authenticating reverse proxy, SSH tunnel or private network in front of it.